A wind-farm operator drafts turbine maintenance reports with Claude from several services on Azure. Its developer wants each service to prove who it is using something Azure already provides, with no credential copied from machine to machine.

Workload Identity Federation (WIF) on Claude Platform does this, and for Azure workloads the party that vouches for the service is Microsoft Entra ID. Entra issues a JSON Web Token (JWT) to the workload. The workload presents that JWT to Anthropic and receives a short-lived Anthropic access token, which it uses to call the Claude API.

The developer learns one setup shape, because it is the same on every Azure platform: register the token audience in the Entra tenant, set up the platform's identity, configure Anthropic with an issuer, a service account and a federation rule, and exchange tokens at runtime.